**Written-out submodule paths in hook or server configuration**

A plugin's hook or server configuration is where Claude Code v2.1.295 or later reads file paths to find out whether a plugin at the marketplace root needs the repository's git submodules. The root is the directory containing `.claude-plugin/`. If such a plugin runs a file from a submodule, write the path out there, as in the example below. Claude Code can't see a path that a script builds while it runs.

```text
${CLAUDE_PLUGIN_ROOT}/vendor/tool/run.sh
```